Sensitivity label blocking, in beta for Claude Enterprise plans, treats searches and folder listings differently in the Microsoft 365 connector. A search of SharePoint, OneDrive, or a whole mailbox leaves out files and emails with a blocked Microsoft Purview label when Microsoft's search index holds that label. Listing a SharePoint or OneDrive folder still shows files with a blocked label by name, though Claude can't open them.